**Claude Opus 4.1 in AWS SDK package 0.4.0 (TypeScript)**

Version 0.4.0 of the AWS SDK package in Anthropic's TypeScript SDK repository (`packages/aws-sdk` in `anthropic-sdk-typescript`) was released on 2026-06-05. Its API change concerned one model: it marked Claude Opus 4.1 as deprecated. The release contained one other feature, which was client support for middleware.